`path_prefixes` is the second half of a two-part test for credentials added through the Claude Tag API, a beta limited to Claude Enterprise organizations. Claude's request has to match an entry in `allowed_hosts` and also one of the path prefixes. It must travel over HTTPS to port 443, though the HTTP method is unrestricted. An empty list lets every path on the allowed hosts pass, and a request that sends JSON `null` for the field stores that empty list.